In the initiating-coverage report template of Anthropic's financial-services repository, the Financials pages (21-24) carry the label "CRITICAL SECTION". Two charts on those pages are flagged "MUST HAVE". One is revenue by product or segment, which the template says to draw as a stacked area chart. The other is revenue by geography, drawn as a stacked bar chart. The template is an asset of the initiating-coverage skill and outlines an equity research initiation report.